**The Network access selector in Claude Code environments**

The **Network access** selector changes which outbound connections a Claude Code cloud environment's sessions can make. It appears in the dialog shown when an environment is opened for editing. Shared environments, which a Team or Enterprise Owner makes available to the whole organization, open as read-only in that dialog. Their network access is changed by an Owner on the **Cloud environments** page in admin settings (claude.ai/admin-settings).